Sofia, a finance analyst, proposes a labeling scheme so that each Anthropic Workspace records its owning department. Her draft names the labels `anthropic_team` and `anthropic_owner`, and she asks an engineer whether Terraform can read them back.

Terraform can read such labels, but those two names won't work. In the Anthropic Terraform provider, the `anthropic_workspace` data source has a read-only `tags` attribute, a map of user-defined string key-value pairs. Tag keys may not begin with `anthropic`, which rules out both of her draft names. Keys such as `team` and `owner` avoid the restricted prefix.

Keys and values are both strings. The engineer reads the whole map like this:

```hcl
output "workspace_tags" {
  value = data.anthropic_workspace.team.tags
}
```